# Troubleshooting: Setup and Credentials in the Anthropic Go SDK

These checks cover the first problems that can appear when a Go program talks to the Claude API through the Anthropic Go SDK.

**The project uses an older Go toolchain.** Go 1.25 is the minimum version the library supports. Upgrade the toolchain before investigating anything else.

**The imports do not resolve.** Confirm that the module was fetched with the `/v2` suffix, and that the import paths carry the same suffix:

```bash
go get github.com/anthropics/anthropic-sdk-go/v2
```

```go
import (
	"github.com/anthropics/anthropic-sdk-go/v2" // imported as anthropic
	"github.com/anthropics/anthropic-sdk-go/v2/option"
)
```

Identifiers from the first path are written with the prefix `anthropic`, as in `anthropic.NewClient`. The functional options that configure a client, such as `option.WithAPIKey`, come from the second path.

**It is unclear which API key the client is using.** Look at how the client was constructed:

```go
// Key passed in code
client := anthropic.NewClient(option.WithAPIKey("my-anthropic-api-key"))
```

```go
// Key taken from the environment
client := anthropic.NewClient()
```

The second form has no key option, so the SDK looks up the `ANTHROPIC_API_KEY` environment variable with `os.LookupEnv`. Verify that the variable is set in the environment of the process that runs the program.

**The key is scoped to the organization.** Find out what kind of key you hold. A personal key or a service account key that is scoped to the organization needs the workspace ID sent with the request, in the `anthropic-workspace-id` header. The Go SDK offers a per-request option for selecting the workspace.

**A call needs to be cancelled.** Cancellation in this SDK is based on contexts. Methods such as `client.Messages.New` accept a context as their first argument, so pass the context that you intend to cancel in that position.